The Claude for Government Analytics page covers organization-wide usage such as requests, tokens, spend and credit balance, but two related tasks are handled elsewhere. It does not show how close each user is to their 5-hour and 7-day limits; the Usage bars on the Users page show that. It also isn't where usage records are sent to an organization's own collector, which falls under Compliance and telemetry.